**How much code does a style need?**

Kenji teaches web design and sets two briefs: an exuberant page for a comics convention and a spare page for a watchmaker. A student asks whether both deserve the same amount of animation code.

They do not, according to the frontend-design skill, an example set of custom instructions for Claude in Anthropic's November 19, 2025 article "How to create Skills: Key steps, limitations, and examples". In a passage marked important, it tells Claude to match implementation complexity to the aesthetic vision.

A maximalist design, like the convention page, needs elaborate code with extensive animations and effects. A minimalist or refined design, like the watchmaker's, needs restraint, precision, and careful attention to spacing, typography and subtle details. The skill gives its reason in one sentence: "Elegance comes from executing the vision well."